**Q: Parts reached a customer but no notification deadline could be worked out. How does the claude-for-manufacturing Quality Register page list that one?**

It sorts the row at the top, with the escape clocks, and the row reads *window unknown*. In the claude-for-manufacturing plugin's quality register record contract, the escape clock (`escape_clock`) is the `notification_deadline` copied from a nonconformance report (NCR). When parts reached a customer and no window could be computed, the `ncr-writeup` skill leaves the clock null and sets a required boolean to true, which is what drives this display:

```yaml
escape_clock: null
escape_clock_unknown: true
```